Marisol runs a small landscaping company and keeps her books in Kick. She already uses Claude for other work and wonders whether she can reach her accounting from there too, so she can look things up and fix entries without switching tools.

The Claude marketplace on claude.com has a plugin for this. It is called Kick, and its listing is at claude.com/marketplace/plugins/kick-co. The listing sums up its purpose in one line: "Search, categorize, edit, and report in Kick." Those four verbs cover what Marisol wants, which is finding records, sorting them, changing them and producing reports.

To get it, she opens the Kick listing and selects the "Add to Claude" button, which opens in a new tab.